Conversations, with 34 operations, is the largest of six tags, followed by Teams with 18, CRM with 12, Deals with 8, Accounts with 2 and ScheduleMeetings with a single operation. Together they add up to 75 endpoint operations, spread over 51 path templates. These counts appear in the coverage table and tag index of `revenue-accelerator.md` in the partner-built Zoom plugin for Claude, and they describe the Zoom Revenue Accelerator API.